**What a parser reads from the per-user cost report**

Code that consumes per-user spend for a Claude Enterprise organization needs the rows themselves, how fresh they are, how to continue paging, and which organization they describe. The rows arrive in `data`, freshness in `data_refreshed_at`, paging in the pair `has_more` and `next_page`, and the organization's ID in `organization_id`. Those five keys are the complete top level of the response from the legacy endpoint `GET /v1/organizations/analytics/user_cost_report`, called Get Per-User Cost.